Which tool should touch which resource in a Claude Managed Agents project? Agent configurations and environment templates are relatively static, so they suit version-controlled files handled by the `ant` CLI, synced by hand or from CI. Sessions are started as work arrives, which makes them the application's job through the SDK. The first group is called the control plane and the second the data plane, giving the recommended split of CLI for the former and SDK for the latter.